**Design note: where session data lives with self-hosted Managed Agents**

This note maps the data in a self-hosted Claude Managed Agents deployment (beta, header `managed-agents-2026-04-01`) and names who removes each piece. The worker is the process we run to serve sessions in our own sandbox.

**Transcripts.** Sessions are stateful resources. A transcript persists until we delete it. Managed Agents is not eligible for zero data retention (ZDR), with a single exception: self-hosted Managed Agents under Legacy ZDR.

**Content that passes through the worker.** Conversation content and tool outputs flow through the worker and stay in our environment. Retaining, redacting, or deleting that data is our job, governed by our own policies. Once content is delivered, Anthropic cannot see what the worker does with it, so anything the worker logs falls under our handling.

**Memory stores.** The store and its version history are hosted by Anthropic. When a session attaches a store, the worker places a working copy under `/mnt/memory/` in the sandbox, syncs changes back while serving the session, and deletes the copy on finishing with that session.

**The failure case.** Deletion of the working copy depends on the worker's teardown. A worker that exits without running it leaves the files on disk. Three tasks therefore belong to us:

1. Removing leftover copies under `/mnt/memory/`.
2. Setting the permissions on that path.
3. Isolating sessions from one another wherever they share a filesystem.

**Summary of ownership.** Anthropic hosts the memory store itself. We decide when to delete transcripts, how to treat the content our worker receives, and how to clear working copies that a skipped teardown left behind.